# How to prepare for the Claude Academy course "Claude with Amazon Bedrock"

This course teaches integrating and deploying Claude through Amazon Bedrock. In 8 hours it goes through API implementation, tool use, RAG (retrieval augmented generation) pipelines, agents, and production-ready applications on AWS. The steps below get you ready for it.

1. **Confirm your AWS access.** You need an AWS account with Bedrock access before you start.

2. **Assess your Python honestly.** Proficiency in Python programming is a prerequisite, so beginners should build that skill first.

3. **Review JSON.** Basic knowledge of handling JSON data is the remaining prerequisite. It connects directly to the course content, because custom tools are designed using JSON Schema, a format that describes the structure of JSON data.

4. **Look over the module list.** The lesson counts show where the weight falls:

| Module | Lessons |
|---|---|
| Course introduction | 1 |
| Working with the API | 9 |
| Prompt engineering | 6 |
| Tool use | 13 |
| Retrieval Augmented Generation | 10 |
| Model Context Protocol | 12 |
| Agents | 7 |

5. **Note the largest module.** "Tool use" has the most lessons. It teaches you to extend Claude with custom tools and functions, and it has you build apps that rely on function calling, multi-turn tool interactions, and batch tool calling. Built-in utilities are covered too.

6. **Schedule the time.** You can divide the 8 hours along module lines and begin with the one-lesson introduction, which covers the fundamentals.